**New to Claude here. I keep retyping the same background and rules at the start of every chat. Is there a feature for this?**

Projects is the feature you want. A Project in Claude lets you upload relevant context and set instructions, and Claude follows those instructions in each chat within that project. It suits any recurring workflow in which Claude should apply consistent standards, follow a specific approach, or remember important context. Contract review is one example: you load your standards and review criteria into a project, add an instruction such as "prioritize payment terms in your analysis," and run each new review as a chat in that project.